**Batch API on the Claude Platform**

The Batch API on the Claude Platform lowers cost by changing the delivery contract. It does not reduce the tokens that you send or generate. You submit a set of requests, they are processed asynchronously within 24 hours, and every token in them bills at 50% off. In Anthropic's Python SDK, each request carries a `custom_id` and its `params`, with `MODEL` as the model name and `prompt` as the user text:

```python
batch = client.messages.batches.create(
    requests=[
        {
            "custom_id": "CLM-001",
            "params": {
                "model": MODEL,
                "max_tokens": 1024,
                "messages": [{"role": "user", "content": prompt}],
            },
        }
    ]
)
```